**Q: I'm drafting my first records request to Anthropic for an official investigation. Is naming my agency's country enough to show where we're based?**

The country is only one of five location details that Anthropic asks for. A law enforcement request for records should include all of these:

- the law enforcement agency's country
- its city
- its state or province
- its zip or postal code
- the law enforcement address

Put them in the email that carries your request, alongside the other items Anthropic asks for, such as the name of the court, department, authority or agency and the contact person's details. This email route is for law enforcement agents who are authorized to gather evidence in connection with an official investigation.